**Troubleshooting: prompt cache reads have dropped on the Claude API**

**Symptom.** An application that uses prompt caching seems slower to start responding, and you suspect that calls no longer read the cached prefix.

**Confirm it first.** Look at the usage data for the calls. Usage is the evidence for cache hits, and inspecting the code is no substitute for it.

**Check for a configuration change.** A different model, a modified set of tools or an altered request setting can restart the cache. If the application changes top-level effort in the middle of a conversation, switch to per-message effort, which fits an append-only conversation.

**Check for edits to history.** Modifying anything already sent can also restart the cache. Conversation history should only grow at the end. Look in particular for client-side trimming: when it runs on every turn, the cache restarts on every turn. Context editing or server-side compaction is the better way to shrink history, because the restart happens only when content is cleared or summarized.

**Check the order of the prompt.** Static content should come first, followed by whatever varies. If a varying piece sits ahead of the static material, move it later. That move changes what the model reads, so run your eval on the reordered prompt.

**If no cause is visible.** Use cache diagnostics. When reads fall and nothing in the application explains it, cache diagnostics shows what changed.

After any fix, return to the usage data to see whether the reads have come back.